**What exactly is the Anthropic Economic Index? I saw the name come up and wasn't sure whether it's a report, a stock index, or something else.**

The Anthropic Economic Index is a public dataset. It tracks how Claude is used along three dimensions: across countries, across occupations, and across tasks. The measurements are drawn from Claude conversations, so the data describes how people around the world use Claude. Because the dataset is public, its usage data is open to explore. One way to do that is through the Anthropic Economic Index plugin in the Claude marketplace, which lets Claude query the dataset.